Reviewing code for an open-source dependency-audit bot, a teammate flagged the session call. It passes the GitHub credential while starting the lead agent, so doesn't the lead get to call GitHub directly?

```python
session = client.beta.sessions.create(
    agent=lead_agent.id,
    environment_id=environment.id,
    vault_ids=[vault.id],
)
```

It doesn't. This Python call starts a Claude Managed Agents (beta) session in which only the researcher, a subagent that the lead delegates to, declares the GitHub MCP server. Servers are scoped to the agent whose definition declares them, so the lead has no access to that server.

Credentials travel differently. The `vault_ids` value is scoped to the session and applies to every thread, the isolated event streams where agents work. That is how the credential in the vault reaches the researcher's thread without being named in the researcher's definition. When the lead needs repository data, it delegates to the researcher.